How long can a syllabus stay available? At a language school, a C# tutoring bot hands course PDFs to Claude, and the config file asks for six months for syllabi, half an hour for warm-up sheets and one day for homework.

Only one of those fits the Claude Files API. `ExpiresInSeconds` must be a whole number of seconds from 3,600 (1 hour) to 7,776,000 (90 days). Half an hour (1,800) is below the floor, and six months is past the ceiling. One day works:

```csharp
FileMetadata homework = await client.Files.Upload(new FileUploadParams
{
    File = new BinaryContent
    {
        Stream = File.OpenRead("homework.pdf"),
        FileName = "homework.pdf",
        ContentType = new("application/pdf"),
    },
    ExpiresInSeconds = 86400,
});
```

The count starts at upload, the value can't be edited afterwards, and a message referencing an expired file fails. Expiry doesn't guarantee deletion. Use `client.Files` without a beta header on SDK 12.41.0 or later.